**Bash tool and dedicated tools compared**

Claude acts by emitting tool calls, which the agent harness (the software scaffolding around the model) handles. Anthropic's April 2, 2026 article on agent harness design notes that Claude doesn't necessarily know an application's security boundary or UX surface, so what the harness can see in a tool call matters. The article contrasts a general bash tool with dedicated tools, also called declarative tools, each of which covers a specific action.

| | Bash tool | Dedicated tool |
|---|---|---|
| Main benefit | Claude gains broad programmatic leverage | The harness gains an action-specific hook |
| What the harness receives | Only a command string, the same shape for every action | Typed arguments that it can intercept, gate, render or audit |

Typed arguments have several uses. A write tool such as edit can carry a staleness check, which keeps Claude from overwriting a file that changed after it was last read. A tool can be rendered as a modal that shows the user a question clearly, offer several options, or block the agent loop until the user gives feedback. For observability, the structured arguments can be logged, traced and replayed.

Bash can also be given a boundary. Claude Code's auto-mode, in research mode when the article was published, has a second Claude read the command string and judge whether it is safe. According to the article, this pattern can limit the need for dedicated tools, but it should only be used for tasks where users trust the general direction. Dedicated tools can still earn their place for certain high-stakes actions, and the decision to promote an action to a tool should be re-evaluated continually.